The third ground rule in `/claude-api latency-optimize`, the latency workflow of the claude-api skill, allows a test on a Claude API application to close without a win. If the gap between the current setup and the change sits inside the measurement noise, the report says "can't tell". If the work finds nothing worth adopting, the report says "no changes recommended". The workflow counts each of these as a result.